A courier depot's desktop agent receives three actions in one turn: open a route, type a driver's name, press Enter. The first one fails. The developer, who wrote the agent loop by hand, answers the other two with an improvised "skipped".

For the beta computer toolset in Claude's Python and TypeScript SDKs (`BetaAbstractComputerToolset20260801`, the class for the computer use tool), there is fixed wording for this case. Once a computer call fails, the SDK's tool runner answers the later computer calls of that turn with:

```text
Not executed: an earlier computer action in this turn failed.
```

A hand-written loop should give exactly that text for each skipped computer call, so the depot's second and third actions both get it. The sentence is specific to computer calls. Skipped browser calls receive a different text, so it shouldn't be reused for them.